**Telling an added, edited or cleared set of instructions apart**

A Claude organization can save standing instructions for Claude that apply to every member. Anthropic's Compliance API feed at `GET /v1/compliance/activities` reveals that they changed but never what they say. Two booleans state whether instructions were saved before (`previous_value`) and after (`current_value`) the change. Going from false to true marks an addition, going from true to false marks a clearing, and true on both sides marks an edit to the text. The entry sits in a `ClaudeOrganizationSettingsUpdated` activity with the type `organization_instructions`.